Every backend service at a ferry operator already gets a machine identity from the company's identity platform. The team adding Claude-written delay notices wonders whether that same identity can get the new service into the Claude API, or whether the vendor they chose rules it out.

Workload Identity Federation (WIF) covers this case if the platform implements SPIFFE, the CNCF standard for issuing identity to workloads. SPIFFE has an open-source reference implementation called SPIRE, and several commercial products issue SPIFFE-conformant identities too. Anthropic does not tie federation to one of them. It federates with any SPIFFE implementation that emits OIDC-compatible JWT-SVIDs, which are SPIFFE identities carried in a signed JSON Web Token.

So the check for the ferry team concerns the token: can their product emit an OIDC-compatible JWT-SVID? If so, whether it is SPIRE or a commercial product, the delay-notice service can federate with the Claude API.